With three candidate Claude models to time, a team does not fully migrate three times. Each candidate gets its breaking changes applied in a test runner or behind a flag, so that it is timed as it would ship. Only the model that the application goes on to adopt receives the complete workflow. On the Claude API, this is what it means to treat a model change for latency as a migration.